**Keeping Claude Code's suggestions while near a usage limit**

As your account gets close to its usage limit, Claude Code stops suggesting your next prompt, and it also skips suggestions once you're at the limit. Each suggestion is a short background request that counts toward plan limits or API costs. If you want this skip held off until the moment you reach the limit, rather than starting as you approach it, set the environment variable `CLAUDE_CODE_ENABLE_PROMPT_SUGGESTION` to `true`.